A veterinary clinic's inventory app has an agent build a monthly reorder spreadsheet, and the developer currently copies the rows out of the agent's chat reply by hand. Claude Managed Agents (in beta) offers a direct route. The developer tells the agent to save the spreadsheet in `/mnt/session/outputs/`, a directory in the session's sandbox. Anything written there becomes available through the Files API, scoped to that session.

In the Python SDK on the Claude API, filtering by `scope_id` requires the `managed-agents-2026-04-01` beta header:

```python
files = client.beta.files.list(
    scope_id="sesn_abc123",
    betas=["managed-agents-2026-04-01"],
)
content = client.files.download(files.data[0].id)
content.write_to_file("reorder.csv")
```

A file can show up a few seconds after the session goes idle, so a missing spreadsheet calls for listing again after a short delay. Once it is listed, its upload is complete.